**Empty results in `PostToolUse` hooks for long commands**

A `PostToolUse` hook that receives a success with no output may be seeing a command that Claude Code moved to the background. Since the December 17, 2026 release (2.1.352), this has happened to commands older than a minute when a subagent has a message. It applies with telemetry off or on Bedrock, Vertex and Foundry, and excludes self-hosted runners and `claude -p`. The workaround disables every background task, not only these moves:

```
CLAUDE_CODE_DISABLE_BACKGROUND_TASKS=1
```